**`client.beta.organization` in the Anthropic Python SDK**

`client.beta.organization` is the Python SDK's entry point to the Claude Admin API, which manages an Anthropic organization (members, workspaces, API keys and more) and does not send messages. SDK releases from August 26, 2026 on include it. Its `retrieve()` method returns the organization's info:

```python
org = client.beta.organization.retrieve()
```

Each operation keeps the same shape across the SDK languages, and only the accessor style changes. TypeScript, for instance, spells sub-resources in camelCase (`apiKeys`, `rateLimits`), while Java chains methods as in `client.beta().organization().users()`.